**Q: I'm writing a fresh handler for Claude's `computer_toolset_20260801`, and an old tutorial switches on an `action` value. What should mine switch on?**

Use two fields of the `tool_use` block together: `name`, which holds the member tool (an individual action such as `left_click`), and `toolset_name`, which is `"computer"`. Member inputs no longer include `action`. The rest of the input, `coordinate` for instance, is the same as in earlier versions.

```json
{
  "type": "tool_use",
  "id": "toolu_01A9r5kQm2LxWc7vT3nZ4bJs",
  "name": "left_click",
  "toolset_name": "computer",
  "input": { "coordinate": [120, 640] }
}
```

The reply side has rules as well. Every `tool_result` that answers a member call needs `"toolset_name": "computer"`, and its content is limited to `text` and `image`.